Code Review (research preview) runs reviews on an organization's GitHub pull requests, making model calls of its own. Inference hooks, through which a Claude Enterprise organization's AI security server allows or denies governed requests, don't cover those calls, and they aren't sent to the endpoint. A review that a user runs locally in Claude Code with `/code-review` is governed.